The task budget, a beta feature, informs Claude Opus 5.6 of the number of tokens available to it across a full agentic loop. Requests that use one must carry the beta header `task-budgets-2026-03-13`. Trying task budgets is among the recommended changes for Messages API applications whose starting model is Claude Opus 4.1, Claude Opus 4.5, Claude Opus 4.6, Claude Opus 4.7, or Claude Opus 4.8.